# How to read one day of connector usage with the Claude API

An administrator or developer who wants to see an organization's usage connector by connector can use the Claude API operation named Get Connector Usage. The operation is in beta, and it belongs to the organization analytics part of the API reference.

**1. Settle on the day.** Get Connector Usage answers for a given day, so the question to bring to it has the form "what was the usage of each connector on this date?"

**2. Send a GET request to the connectors path.** The method and path are:

```
GET /v1/organizations/analytics/connectors
```

**3. Read the results by connector.** The usage comes back on a per-connector basis for the chosen day.

**4. Follow the pagination.** The endpoint pages its results with cursors. A cursor is a position marker in a list of results that lets a client resume reading where the last page stopped. Because the results are paginated, a client should not assume that the first response holds the whole day's data, and it should keep reading until no pages remain.

The reference page for the endpoint is titled Connectors and is published at https://platform.claude.com/docs/en/api/beta/organization/analytics/connectors.